How a developer evolves from traditional coding to AI-powered development supervision is a question that Claude Code power users address with practical guidance in one of Anthropic's on-demand webinars. In the same session they share advanced techniques and quantified insights on return on investment (ROI). That webinar is "Claude Code Best Practices: Power User Insights from Lightspeed Portfolio Companies."